While reviewing a colleague's pull request, Priya, a backend lead at a logistics firm, sees retry logic in two places: where the Zoom event stream reports a fault and where it reports that it has ended. She wonders whether both are needed.

In the error-handling example of the partner-built Zoom plugin's WebSocket connection reference, found in Anthropic's knowledge-work-plugins repository, only the second place reconnects. The `error` handler logs and does nothing more:

```javascript
ws.on('error', (error) => {
  console.error('WebSocket error:', error);
  // The 'close' event will follow, handle reconnection there
});
```

The comment gives the reason: a `close` event follows the error, so reconnection belongs in the `ws.on('close')` handler, which receives the close code and decides what to do. Following this pattern, Priya would ask her colleague to keep the logging in `error` and leave the retry in `close`.